**`issuer_url` mismatch in Okta federation**

`issuer_url` is the setting behind the most common Okta-side cause of a failed Workload Identity Federation exchange with Anthropic: the value does not match. It belongs to the federation issuer, the Anthropic resource that registers the Okta authorization server for Claude API access. The URL must include the `/oauth2/<auth-server-id>` path, and the Okta org authorization server is not usable.

```json
{
  "name": "okta-prod",
  "issuer_url": "https://acme.okta.com/oauth2/aus1a2b3c4d5e6f7g8h9",
  "jwks": { "type": "discovery" }
}
```